Server addresses, access tokens and the container identifier are missing from what the Claude Messages API saves for a message thread (beta), its short-lived server-side conversation. This affects code that builds later turns. Such code correctly omits `system` and `tools`, which belong to the first request only, but it must not treat every setup field that way. Because MCP server URLs, MCP tokens and the container `id` are unstored, `container` and `mcp_servers` go into every request of the thread that relies on them.